Fan-out, the step in which an agent splits a task among parallel subagents, is the expensive part of an orchestration mode on the Claude API. The mode is a session-level switch that makes fan-out the default for substantive requests. One request can spawn many subagent conversations, so token usage is multiplied compared with answering in a single conversation. Anthropic's guidance is to reserve the mode for work that justifies that cost.